**Creating or improving a skill in a Claude Code plugin**

A plugin author who asks to "write a new skill", "improve skill description", "organize skill content", "add a skill to plugin" or "create a skill" is using phrases that trigger guidance from Anthropic's plugin-dev toolkit. The guidance adapts the skill-creator methodology to Claude Code plugins and points to the toolkit's own skills as templates worth studying. It serves both new skills and existing ones that need better quality, and it is packaged as the skill-development skill.